**Q: Quant shop. Where does Anthropic say to begin with Claude?**

Inside the code. Anthropic's guide "The AI Investment Firm" recommends that quantitative and systematic firms start with Claude Code inside the research codebase. It then names two processes distinctive to this kind of firm. The first is agent fleets, meaning many agents at work, that propose, implement and score signals. The second is replicating papers on the firm's internal data. Both appear on the guide's "Key implementations by strategy" page, which pairs each kind of investment firm with a place to start and with the processes that other kinds of firm don't have.